# Worked example: one user through the SEP-990 flow

This walkthrough follows an employee, Mara, through the high-level authorization flow of SEP-990, the Model Context Protocol (MCP) proposal created on 2025-06-04 for enterprise identity provider (IdP) policy controls. Five participants take part: Mara's browser, the MCP client, the MCP authorization server, the MCP resource server, and her company's IdP.

**Stage 1: logging in to the client**

1. The MCP client redirects the browser to the IdP.
2. Mara logs in at the IdP.
3. The IdP returns an IdP authorization code to the browser, which passes it to the client.
4. The client sends the IdP a token request containing that code and receives an ID Token.

Mara is now logged in to the MCP client, and the client stores the ID Token.

**Stage 2: the policy check**

5. The client asks the IdP to exchange the ID Token for an ID-JAG, the credential that it will present to the MCP authorization server.
6. The IdP evaluates its policy and then responds with the ID-JAG.

**Stage 3: obtaining access**

7. The client sends a token request with the ID-JAG to the MCP authorization server.
8. That server validates the ID-JAG and returns an MCP access token.

**Stage 4: using the server**

9. The client calls the MCP API on the MCP resource server with the access token and gets back an MCP response with data. This step repeats for further calls.

The browser appears only in the first stage of this flow. The later exchanges run between the client and the IdP, the authorization server, or the resource server.